An elevator-maintenance dispatch tool moved its agent's signed identity token out of the `Authorization` header by switching the MCP server entry to `agent_token_header`. The developer's existing gateway test still passes, but she suspects that it exercises the old header.

She is right. On self-hosted Claude Managed Agents, `cma-server check-gateway` sends an MCP gateway valid and invalid tokens, one header per run, `Authorization` by default. Add `-agent-token-header` to test `Agent-Identity-Token`:

```bash
./cma-server check-gateway -config check-gateway.yaml -agent agent_011CYm1BLqPXpQRk5khsSXrs \
  -url https://mcp-gateway.example.com/tickets -agent-token-header
```

Here `check-gateway.yaml` is the command's own settings file, with the server's `mcp` and `agent_identity` sections, and `-agent` is an agent that the gateway allows.

The command sends no vault credential, the stored secret that would go in `Authorization`. If a receiver requires that credential to list tools, the command always fails, so test that receiver in a session.